**Q: Claude and I finally worked out the right Datadog query pattern in Slack. How do I get that used company-wide when I'm not an Owner?**

That belongs in a skill. For Claude Tag (Claude in Slack), a skill in your organization's plugin marketplace is how Claude learns to use a tool correctly or follow a specific process org-wide. It reaches every workspace and channel it has been added to.

An organization Owner adds the skill, but anyone can ask Claude to open a pull request proposing the change, which an admin then reviews:

```text
@Claude that worked. Open a PR to the skills repo so this query pattern is part of the Datadog skill.
```

Asking Claude to remember it as channel memory would generally reach only the channel where you said it.